Smartling's MCP server, listed as a plugin in the Claude marketplace, gives users control over translation jobs from their AI assistant. According to the listing, they can create jobs, monitor them and manage them. It names specific job actions as well: adding content, removing content, authorizing work and reviewing job history. These jobs belong to Smartling, a cloud-based translation management platform.